Putting a product cutout on a backdrop, resizing to exact dimensions, converting a file, laying out a contact sheet and reusing a brand kit are image-finishing chores that one Claude plugin says it handles. The cutout is the user's own. These functions appear together in the Claude marketplace listing for ZSky.